Spring.new, a platform for building custom business applications from natural language prompts, evaluated multiple AI models and then selected Claude on Google Cloud's Vertex AI. Anthropic's customer story gives three reasons for the decision. The first was reliable code generation and tool execution, the second was enterprise security and compliance, and the third was performance and scalability.